For organizations in the EU, the policy-starter skill (ai-governance-legal plugin, Anthropic's claude-for-legal repository) lists four kinds of model AI policy source for Claude to work from. The first is the EU AI Act compliance framework, with Article 4 on AI literacy and Article 17 on quality management singled out. The second is AI guidance from national DPAs, specifically CNIL, DSB, Garante and AEPD. EDPB guidelines and the AI policies of EU institutions complete the list.